**Q: So with UST CarePath, Claude just sends its recommendations straight to members with no person checking them?**

That isn't how it works. UST CarePath, UST's healthcare offering, requires human approval before any member-facing recommendation. What Claude does in CarePath is take scattered claims and care data and turn it into clear next steps, and a person approves a recommendation before a member sees it. The UST case study on claude.com presents CarePath as one of the systems UST builds and runs for clients with Claude embedded. In healthcare, as in telecom and banking, UST pairs Claude with human approval steps and audit controls.